An IT help-desk bot spent its last six turns chasing a printer driver that turned out to be irrelevant. The technician wants to back up to the point before that detour, and the developer goes looking for a way to copy the conversation as of an older reply.

The bot uses the SDK helper for message threads, a Claude API beta (header `message-threads-2026-08-12`) that keeps the conversation on the server. The helper's `thread.fork()` won't do this job, because a fork always begins with the entire conversation and never from an earlier response. The detour would come along.

The params are the right starting point. `thread.params` (C#, Go: `thread.Params`; Java: `thread.params()`; PHP: `$thread->params()`) holds the helper's fields and all the messages. The developer trims `messages` to end before the printer turns and passes the result to the method that creates a helper, which starts a new thread.